**Tried `incident-*` as the on-call channel prefix for Claude. Why isn't it accepted?**

Wildcards aren't accepted, because a Claude Tag on-call channel-name prefix matches Slack channel names literally. Drop the asterisk and enter `incident-`. The prefix is what has Claude automatically join public channels with matching names, and it follows these rules:

* It takes lowercase letters, numbers, hyphens, periods, and underscores.
* It runs 3 to 79 characters.
* It starts with a letter or number.

By those rules, `Incident-` fails on the uppercase letter, `-incident` fails on its first character, and `in` is too short. You set the prefix at `claude.ai/oncall`, on the Team or Enterprise plan.